An engineer at a travel-booking company already loads `anthropic_access` events, the records of Anthropic staff viewing content, from the Compliance API Activity Feed into a warehouse table. He is about to write a second parser for the events that report content being kept past normal retention.

The second parser is unnecessary. Under Access Transparency on Claude Platform, preservation events have type `cmek_preserve` and carry the same fields as `anthropic_access` events. Only the event type differs, so one parser handles both. An excerpt of a preservation event:

```json
{
  "type": "cmek_preserve",
  "created_at": "2026-07-02T09:41:53.204118Z",
  "accessed_at": "2026-07-02T09:41:50.118764Z",
  "resource_details": { "type": "message", "id": "msg_0ExampleExampleExample" },
  "reason_code": "policy_violation_investigation"
}
```

One field needs care when he labels columns: on a `cmek_preserve` event, `accessed_at` records when the content was preserved.